Dan rated a customer green last month, then learned from a support colleague that the same customer had several angry tickets open. He runs renewals for a hospitality software firm, and his health reviews never included the help desk.

For account tracking in Claude Cowork, three connectors are suggested: Salesforce, Google Drive and Zendesk. Connectors let Cowork work directly with those systems, and they are set up under Customize → Connectors. Zendesk is the one that closes Dan's gap. It is added as a custom connector, and it lets Cowork read open and recently solved tickets. With those tickets in view, the red, yellow or green health call reflects what support is actually seeing. Dan keeps control of permissions and access for the tools he connects.